In cite-then-fetch, a tool pattern for the Claude API, web search surfaces candidate URLs and web fetch retrieves full page content for the relevant ones. Claude runs a search, looks over the snippets, chooses the two or three results that appear relevant, and fetches just those. This avoids fetching everything upfront. The pattern's `tools` array, shown apart from the remainder of the request, is:

```json
{
  "tools": [
    { "type": "web_search_20260209", "name": "web_search" },
    { "type": "web_fetch_20260209", "name": "web_fetch" }
  ]
}
```